# Questions and answers: getting oriented in the StockPilot repository

**Where does StockPilot come from?**
It is the sample inventory-management agent of Workshop W5 at Code with Claude 2026, a 45-minute session titled "Compose multi-agent systems with Skills and MCP". The files are in `agent-decomposition/` within Anthropic's GitHub repository anthropics/cwc-workshops.

**Is the code kept up to date?**
No. The materials are marked as not maintained and not accepting contributions.

**What must happen before the first eval?**
Clone the repository, enter the folder, and run these commands, adding an `ANTHROPIC_API_KEY` to `.env` after copying it:

```bash
cd cwc-workshops/agent-decomposition
uv sync
cp .env.example .env
uv run seed
uv run evals --agent before
```

**Is the inventory data real?**
It is simulated. `uv run seed` generates it, with 250 SKUs.

**Which folder do I edit?**
Work in `agents/starter/`, where `agent.py` is the source of the deployed agent. `agents/before/` contains the original and is read-only.

**What does `uv run deploy starter` do?**
It pushes your working copy to Claude Managed Agents. The upload consists of 5 data CSVs, 5 skills and the legacy tool module, after which the agent and environment are created or updated. The step takes about 20 seconds and ends with a Console URL.

**Why does Claude Code explain itself before changing my files?**
The repository's `.claude/CLAUDE.md` tells it to "explain-then-edit". It still makes the change you ask for, but shows the reasoning first, because the workshop wants participants to learn as they iterate. A suggested prompt is "what does list_low_stock return and why is that expensive?"